The office manager at a dental supply distributor wrote a staff guide to the company's AI assistant in spring, and by summer parts of it were out of date. Her colleagues still only type questions into a chat window. She asks whether her team is unusually behind.

Attendees of the Claude SMB Tour, Anthropic's series of free workshops for small business owners, described the same pattern. Lina Ochman, Anthropic's Head of U.S. SMB, wrote in September 2026 that many of them already used Claude chat daily but hadn't tried Claude Cowork, skills, or connectors. Others told Anthropic that features arrive faster than they can track, and that any training they write for their team goes stale almost immediately. Ochman reported that what closed the gap on the tour was time on the keyboard with someone nearby to help, building a first workflow.